**Where to allow or block specific Claude Code actions**

Letting Claude read everything in a directory without repeated approval, or preventing it from modifying sensitive files at all, is done through granular permissions in Claude Code. No separate configuration file is required for this. Such permissions can be scoped to a project, a user or a local setup, and they sit in the JSON files that already carry hook definitions: `.claude/settings.json`, `~/.claude/settings.json` and `.claude/settings.local.json`.